**Eager streaming is on, the request is streamed, yet one tool's arguments still land in a single lump at the end. Other tools trickle in fine. Bug?**

Look at whether that tool also sets `strict: true`, and at which model you call. On Claude Opus 5.6 and Claude Sonnet 5.6, a Claude API tool with both `strict: true` and `eager_input_streaming: true` is still checked, and its input can arrive all at once at the end instead of in fragments. That is expected behavior on those two models. Normally `eager_input_streaming: true` removes buffering and validation for a tool's input, which explains why your non-strict tools stream piece by piece. For the strict tool, write your UI so it tolerates the input showing up late and whole.